**`mcpPersistentAlwaysAllowEnabled` in Code sessions (Claude Desktop v2.42304.0, 3P)**

For third-party (3P) deployments, `mcpPersistentAlwaysAllowEnabled` was extended in Claude Desktop v2.42304.0 (2026-10-15) so that it also applied to Code sessions on the device, in WSL, and over SSH. With the value `false`, approval prompts for MCP tools offered "Allow for this session" in place of "Always allow". Scheduled tasks then offered no lasting approval either, unless `mcpScheduledTaskApprovalLifetimeDays` was set to one day or more.